Notes for colleagues have crept into the instructions of a ski resort's guest-information bot: which team owns it, which season it covers, a line explaining what it is for. The developer wants the model's instructions kept apart from this bookkeeping.

A Claude Managed Agents agent object offers three optional top-level fields for the job. `system` is a string holding the system prompt. `description` is a string describing the agent. `metadata` is an object of arbitrary key-value pairs. A body for `POST /v1/agents` could read:

```json
{
  "name": "Guest info",
  "model": "claude-opus-5-6",
  "system": "Help guests with lifts, lessons and rentals.",
  "description": "Answers guest questions for the resort app.",
  "metadata": {"team": "guest-services", "season": "winter"}
}
```

The keys `team` and `season` are the developer's own choice. Any of the three fields can be left out, because only `name` and `model` are required.